**Compaction on demand and message threads**

Compaction on demand isn't supported on message threads, the beta Claude Messages API feature (header `message-threads-2026-08-12`) that stores a conversation on the server. A request that includes `thread` returns a 400 error in two cases: it sets the `compaction` parameter, or it sends a `compaction` block with a `signature`. Only compaction on demand adds a `signature` to that block. The feature's beta header, `compact-2026-09-04`, can still be sent on a thread.